`itemClass` is an argument of the `#[Constrained]` attribute in the Anthropic PHP SDK. Placed on an `array` property of a structured output class, it names the class of the array's elements, which is a nested model implementing `StructuredOutputModel`. The SDK then adds an `items` schema for that array to the JSON schema Claude receives. It can be combined with `minItems`, as in this property holding at least one `Address`:

```php
#[Constrained(itemClass: Address::class, minItems: 1)]
public array $addresses;
```